# Troubleshooting: the Claude API reply is not a string

**Applies to:** TypeScript code that calls `messages.create` with the Anthropic SDK (`@anthropic-ai/sdk`).

**Symptom.** A script asks Claude to review some code, then handles `response.content` as if it were the review text:

```typescript
const response = await client.messages.create({
  model: "claude-sonnet-5",
  max_tokens: 2048,
  system: "You are a terse senior code reviewer. Give feedback in one paragraph.",
  messages: [
    { role: "user", content: `Review this code:\n${buggyCode}` },
  ],
});

console.log(response.content);
```

Here `client` comes from `new Anthropic()` and `buggyCode` is a string holding the code under review. The request is correct: the code is embedded in a user message and the reviewer persona is set in `system`. What gets logged, though, is an array instead of a plain paragraph.

**Cause.** The `content` of a response is an array of blocks. A block is one piece of Claude's output, labeled by its `type`. A simple text answer usually arrives as a single block whose type is `text`, but that is not guaranteed. Claude can return several blocks in one response, including text, tool calls and thinking.

**Fix.** Iterate over the array and test each block's type before reading from it:

```typescript
for (const block of response.content) {
  if (block.type === "text") {
    console.log(block.text);
  }
}
```

**A fix to avoid.** Taking the first element of the array and assuming it is text relies on the usual single-block case. Loop and check the type every time, even when the prompt only asks for a paragraph of prose.